`ant profile activate <profile>` switches the `ant` CLI's active profile, a step needed after an `org:admin` login has made `admin` active. Managed Agents resources in Anthropic's beta Terraform provider require a Claude API credential that acts in one workspace. Pass the profile that `ant profile list` marked `*` before the admin login. If none was marked, or `admin` was, pass another workspace login. Where no workspace login exists, create one:

```sh
ant auth login --profile default
```